Regulations can come into existence, or take effect, after a company has recorded which regimes apply to it. If working out the regimes afresh for an AI use case turns up one absent from that record (the regulatory footprint), Claude flags it among the assessment's recommendations, cites the authority behind it, and advises bringing the footprint up to date. This handling is prescribed by `aia-generation`, the AI impact assessment skill in Anthropic's claude-for-legal repository, which lists it as a second footprint failure mode.